**When a user wants to type, ask, or change direction**

A user looking at an MCP App in Claude may want to type something freeform, ask a follow-up question, get a point clarified, have a result refined or redone, or move to another context or topic. None of those belong in the app's own interface, and neither does any other request that gains from Claude interpreting it. MCP Apps are interactive interfaces that sit within the conversation, and Claude's design guidelines route all of these interactions to the chat input.